# Briefing: HD video in the Zoom Video SDK for Web

**Scope.** This briefing covers what the video-sdk/web skill of the Zoom plugin, found in Anthropic's knowledge-work-plugins repository, advises for HD video in browser-based Zoom Video SDK sessions. One part concerns the web server and the other concerns the app's code.

**Server side.** Under the heading of SharedArrayBuffer, the skill recommends two response headers for optimal performance and HD video:

```
Cross-Origin-Opener-Policy: same-origin
Cross-Origin-Embedder-Policy: require-corp
```

The skill adds a note on versions: as of v1.11.2, SharedArrayBuffer is elective, meaning that it is not strictly required.

**Client side.** An app should confirm HD capability before enabling it. The media stream, returned by `client.getMediaStream()`, has two methods for this. The first, `isSupportHDVideo()`, reports whether 720p is supported. The second, `getVideoMaxQuality()`, returns the maximum video quality as a number.

| Returned number | Quality |
|---|---|
| 0 | 90P |
| 1 | 180P |
| 2 | 360P |
| 3 | 720P |
| 4 | 1080P |

Video is started with the `hd: true` option only when the 720p check passes:

```javascript
const stream = client.getMediaStream();

// Check if 720p is supported
const hdSupported = stream.isSupportHDVideo();

// Get maximum video quality
const maxQuality = stream.getVideoMaxQuality();

// Start video with HD
if (hdSupported) {
  await stream.startVideo({ hd: true });
}
```

**Reading the result.** The value in `maxQuality` is a code and not a pixel count, so a 3 stands for 720P and a 4 for 1080P. In this pattern the condition on `startVideo({ hd: true })` is `hdSupported`, the result of `isSupportHDVideo()`.